An AWS organization policy can be the reason that a customer-owned Amazon S3 bucket stops working with Enterprise Frontier Safeguards (EFS, in beta). If such a policy now keeps Anthropic out of the bucket, add Anthropic's AWS account to the policy. It is one of several possible causes, alongside removed IAM roles and a disabled KMS key, and each has its own fix.